**Our error-rate chart spiked the day we started cleaning up old threads. Are we breaking something by archiving?**

*We treat every `session.thread_status_terminated` in Claude Managed Agents as a crash.*

The spike likely comes from that rule, since archiving a thread is one of the things that makes Managed Agents (beta) send `session.thread_status_terminated`. The event says the thread terminated, and failure is only one possible cause. An unrecoverable error triggers it. So does an archive call such as:

```
POST /v1/sessions/{sid}/threads/{tid}/archive
```

It also appears when an advisor consultation thread finishes its consultation; the advisor is a model the primary thread can consult mid-turn for guidance. Match the event's `session_thread_id` against the threads you archived, and set advisor threads aside, before counting a termination as an error.